**Since Claude Code can run my SubagentStart hook more than once for one subagent, won't my `additionalContext` pile up as duplicates? And what happens to it after compaction?**

It won't pile up. `additionalContext` is the string a `SubagentStart` hook returns to add to a subagent's context. On a repeat run for the same subagent, such as when Claude resumes it, Claude Code injects the returned text only if the subagent's context doesn't already hold the copy from an earlier run.

Compaction is covered too. Once auto-compaction has discarded that copy, the next run's context is injected again. You can return your context on every run and leave the deduplication to Claude Code.